**Partial or full: how a tile's state decides its cache header**

Whether a Merkle hash tile from the Access Transparency transparency log (Compliance API, beta) may be stored depends on whether it is full. A full tile never changes, and neither does a full entry bundle of leaf bytes, so both arrive with `Cache-Control: private, max-age=604800, immutable`. A partial tile belongs to the other group, together with checkpoints, proofs, the key set, error responses and anything else the log serves. That group is marked `Cache-Control: private, no-store`.